**Will a quicker agent check less?**

The QA lead for an airline seat-booking site likes the idea of shorter agent runs but fears that Claude Opus 5.6 would get there by dropping the slow end-to-end suite. Anthropic's slow-command reminder, sent as a system message when a command passes 15 seconds (up to once per minute), is written to gain time through parallel work. These are its relevant lines:

```text
Still run every test and check you normally would, just as often, including the slow ones. Split slow commands, such as test suites, into parts that don't depend on each other and run them at the same time in one tool call. When you write a script to check or measure something, make it finish in about a minute, unless you need a longer run to get a reliable answer.
```

So the slow suite still runs as often as before, divided into independent pieces. Anthropic's testing showed about 15 percent less average time, similar quality, and slightly higher cost.